**Q: `/chronology` can't reach a declared document source. Does it just skip it?**

No, at least not silently. The `/chronology` skill in Anthropic's litigation-legal plugin (repository anthropics/claude-for-legal) draws partly on declared sources, meaning the document-storage locations listed in the plugin's CLAUDE.md configuration, such as a Gmail archive or a SharePoint legal folder. When one of those can't be accessed, the skill tells Claude to name it explicitly in the Gaps section of the output rather than silently proceeding. Counsel reading the finished chronology can then see exactly which declared location contributed nothing because it was out of reach.